`system_message` is one of the event attributes in the `initial_events` list of `anthropic_beta_deployment`, a resource of the Anthropic Terraform provider. Its `content` attribute is a list of system content blocks to append, and those blocks are text-only. Every block requires a `text` object, and the `text` string inside that object carries the actual words.

```terraform
initial_events = [
  {
    system_message = {
      content = [
        { text = { text = "Write reports in markdown." } },
      ]
    }
  },
]
```